**How to change a custom skill that is already uploaded**

When an uploaded custom skill for Claude needs new capabilities, the work starts on disk. Edit the files in the skill's local folder, upload the folder again as a new version under the skill ID it already has, and then run a test against the result. For a financial analysis skill kept in `analyzing-financial-statements`, the edit might go into the script `interpret_ratios.py`. This sequence of enhancing, creating a version and testing is the one followed in "Building custom Skills for Claude", a Python notebook that the Claude Cookbook published on October 15, 2025.